Before renewing a third-party design tool, a procurement officer named Elias wants a sense of how often staff ask Claude to recreate their artifacts in it. The Claude Compliance API has an activity for this:

```
GET /v1/compliance/activities?activity_types[]=claude_artifact_partner_send_requested
```

`claude_artifact_partner_send_requested` records a member using "Send to" on an artifact to ask Claude to make a copy in a partner application, meaning a third-party application listed in Claude's connector directory.

Two limits shape how Elias reads the count. The activity marks the request, whether or not Claude went on to make the copy, so it does not measure finished copies. These requests are also reported by the member's Claude app, and some may not be recorded, so the real number of requests can be higher.